**Q: I've run proposal teams for years. My assumption is that the AutoRFP.ai connector has Claude write questionnaire responses from scratch, ignoring what we've already signed off. Correct?**

No, AutoRFP.ai's Claude marketplace listing describes the opposite. It says that the connector lets you draft with content your team has already written and approved. Three situations are named: answering a security questionnaire, building a proposal section, and replying to a due diligence questionnaire (DDQ). In each of them, according to the listing, Claude works from your team's reviewed answers. The listing calls the result an "accuracy-first response," which is its own wording for the product. The connector requires an AutoRFP.ai account.